The `/ip-legal:takedown` skill in the ip-legal plugin of Anthropic's claude-for-legal repository separates outgoing documents from internal ones. A DMCA notice or counter-notice goes to the service provider's designated agent and must not carry this header:

```
PRIVILEGED & CONFIDENTIAL — ATTORNEY WORK PRODUCT
```

The skill's reasoning is that the notice is not privileged; it is a statement made in a statutory process. Internal drafts, pre-send briefs, fair-use analyses and triage memos keep the header, per the `## Outputs` section of the plugin config.